To count as certified in a run of the math-proof plugin's siege skill, a proof has to be checked in its full written form; a check of an outline or sketch does not qualify. Each such check comes from its own verify query and is recorded in the ledger with two references. One is the query's locator, such as `round3_q2`. The other is a ledger id, in the form "#12" or "entry 12", pointing to the [GOAL] line or to a line it cites, with one record at minimum pointing directly at [GOAL]. These records are the lines tagged [AUDIT].